The night before an investment committee meeting, an associate suspects that the numbers behind her peer table are unreliable. One company's revenue looks oddly small, two cells are empty, and two data providers disagree on another figure.

The comps-analysis skill, from Anthropic's financial-services GitHub repository, teaches Claude to build comparable company analyses and names three data quality red flags. The first is inconsistent time periods, meaning quarterly and annual figures mixed together. The second is missing data without explanation. The third is significant differences between data sources, which the skill puts at more than 10% variance.

She can check her table against each one. The small revenue figure may be a quarterly number among annual ones. The two empty cells count as a flag as long as nothing explains them. The disagreement between providers counts as significant if the gap exceeds 10%.